**Our app already calls the Messages API directly. Do model calls from a self-hosted Claude Managed Agents server get different retention treatment from Anthropic?**

When the server's inference provider (the service that answers its model calls) is the Claude API, the data retention agreement and settings that your organization has with Anthropic apply. Anthropic's standard retention is described in its [commercial data retention policy](https://privacy.claude.com/en/articles/7996866-how-long-do-you-store-my-organization-s-data).

If your organization has a legacy zero data retention (Legacy ZDR) arrangement, it covers these calls in the same way as your other Messages API calls. One exception matters: some models have their own data retention requirement, which applies wherever they're offered, so check whether your model is one of them.